Generating accurate code without depending on stale training data is one stated purpose of a Claude marketplace plugin built around Mastercard's developer platform. Its listing makes that claim and adds that AI agents can also discover Mastercard's services and retrieve integration guides. The plugin that the listing describes in these terms is called Mastercard Developers.